A founder of a furniture company is filling in the list of what his business will own at the end of each forecast year, and he isn't sure where each number should come from.

The formula reference of the 3-statement-model skill, in Anthropic's anthropics/financial-services repository, gives each asset line of the balance sheet an origin:

```
ASSETS
  Cash (from CF ending cash)
  Accounts Receivable (from WC)
  Inventory (from WC)
  Total Current Assets
  
  PP&E, Net (from DA)
  Deferred Tax Asset - NOL (from NOL schedule)
  Total Non-Current Assets
  Total Assets
```

The three current assets are Cash, taken from ending cash on the cash flow statement (CF), and Accounts Receivable and Inventory, both taken from the working capital schedule (WC). The two non-current assets are net property, plant and equipment, from the depreciation and amortization schedule (DA), and the deferred tax asset for net operating losses (NOL), from the NOL schedule.